**Why an agent may have no task list tools**

An agent built on TypeScript Agent SDK v0.3.268 or later (bundling Claude Code v2.1.268 or later) can lack task-tracking tools because of its model. Only Claude Opus 4.7, Claude Sonnet 4.6, Claude Haiku 4.5 and models earlier than those receive the tools without any action. For all remaining models, and for model IDs unknown to Claude Code, an opt-in is needed. The five tools under this rule are `TaskCreate`, `TaskGet`, `TaskUpdate`, `TaskList` and `TodoWrite`.